**Where did the worker rules in clinical-note-extract measurably help?**

On six of the 15 trap types (specific extraction pitfalls) in the eval reported in the skill's README. The clinical-note-extract skill is part of Anthropic's experimental Claude for Healthcare plugin, and its eval compares scores without and with the rules:

| trap | without rules | with rules |
|---|---|---|
| negation | 1/3 | 3/3 |
| family_history | 0/1 | 1/1 |
| multi_axis | 0/2 | 2/2 |
| indication_vs_finding | 0/1 | 1/1 |
| parametric_leak | 2/3 | 3/3 |
| batched_refusal | 0/1 | 1/1 |

These figures came from a single run with N=1 per trap for most rows, so the README says to expect ±1 variance across runs. The README does not name the model version behind the results.